Moving traffic back out of the zero data retention (ZDR) workspace is something a platform on the Claude API must be ready to do for any customer that Anthropic approved. Anthropic can withdraw an approval after the end customer's requests have already been running with ZDR. In that case they belong in the workspace with 30-day retention again. The signal for the move is on the end customer's user profile: the `data_retention_exemption` status is no longer `active`.